Claude for Excel handles many native Excel operations on request: sorting, filtering, editing pivot tables, applying conditional formatting, and creating data validation dropdowns. The add-in has unsupported capabilities too. It does not support data tables, and it does not support macros and VBA operations. These are among the current limitations of the add-in, which is available on Pro, Max, Team, and Enterprise plans.